**Stopping the browser fallback for Microsoft 365 sign-in in Claude Desktop**

Keeping the Microsoft 365 refresh token with the operating system's sign-in broker (WAM on Windows, the Company Portal SSO extension on macOS) means making sign-in fail when that broker is unavailable, instead of falling back to the browser. Claude Desktop has done this since v1.49585.0 (2026-09-08) when `microsoftAuthBroker` is `required`; the connector also deletes any on-disk token cache from a previous browser sign-in. Two limits apply. The value is unsupported on Linux, which lacks a broker. Older releases treat it as `disabled` and sign in through the browser only, so wait until all devices have reached v1.49585.0.